**`MessageCreateParams::new`**

`MessageCreateParams::new` builds a message request in the Anthropic SDK for Rust (the `anthropic` crate, in public beta). The first argument is a `Model` value, and the second holds the messages, where `MessageParam::user(...)` creates a user message:

```rust
let params = MessageCreateParams::new(
    Model::ClaudeOpus5_6,
    [MessageParam::user("Hello, Claude")],
    1024,
);
```

This example passes `1024` as the third argument. All three types come from `anthropic::types::messages`.